**Check running** is what the **Risk detection** page shows in self-hosted Claude Managed Agents while a check, a review of recent agent sessions for risks, is in progress. It stays until the check ends, which can take several minutes. The page then lists one row for each risk and agent, and high risk comes first.